**Do all Claude models take `role: "system"` messages in the middle of a conversation?**

No. Support is limited to the models listed on Anthropic's Mid-conversation system messages page. A model missing from that list, Claude Sonnet 5 being one example, does not accept them. The features that travel with those messages are unavailable there too: `tool_addition`, `tool_removal` and `clear_at`.

This matters most in a Claude API harness that routes one conversation across models. A history that worked on a listed model has a shape the unlisted model won't accept once it contains such messages. Check each model in your route against that page. For an unlisted one, omit those messages from its requests and carry what is still in force in its top-level `system` and `tools`.